An overnight agent migrates a game studio's asset descriptions, making hundreds of tool calls in one conversation. By the end, each request drags along file listings from hours earlier. The same studio also has a player-support bot whose chats end after a few turns.

Claude Platform has two context lifecycle levers, which limit what a session carries forward. Context editing clears stale tool results. Automatic compaction, triggered by its threshold, stops long loops from carrying their whole history forward.

These levers only pay on a session long enough to need them, so the migration agent is the candidate and the support bot likely is not. In Anthropic's issue-triage measurements on an earlier model without preserved thinking (before Claude Opus 5.5), they saved little or nothing on a 20-issue run. On a run with 2.6 times the tokens, compaction cut cost while context editing changed nothing. The studio should compare net cost per session.